**When Claude Code ignores `plansDirectory`**

The `plansDirectory` setting picks the folder for Claude Code's plan-mode files, but some values send plans to `~/.claude/plans` anyway. One case is a path that resolves outside the project root, such as `"../plans"`. Another applies on macOS, Linux and WSL: a resolved path containing a backslash, such as the Windows-style `"docs\\plans"`. Use a forward slash instead, which also works on Windows:

```json
{
  "plansDirectory": "docs/plans"
}
```